A computer science student named Wen is adding a setting by hand to the Anthropic SDK for TypeScript and can't decide which letters of an abbreviation to capitalize.

`REVIEW.md` in anthropics/anthropic-sdk-typescript settles this for PascalCase and camelCase names. An initialism, meaning an abbreviation such as API or URL, must be in capitals, as in `APIKey` and `baseURL`, unless it starts a camelCase name, as in `apiKey`. In an option or property, the spelling is `Id`, as in `userId`. A product name that isn't an initialism must keep its capitals, as in `GitLab`.

Reviewers report a word in the wrong case as Important when it appears in a new hand-written public name, parameter or option. Two cases are excused: a name that overrides or implements an existing one, and the same option on another client. Wen's option is neither, so she follows the casing rule.